`anthropic-version` and `anthropic-beta` are the two optional headers of Get Federation Issuer, a beta organization endpoint of the Claude API at `GET /v1/organizations/federation_issuers/{federation_issuer_id}`. The `anthropic-version` header takes a string, for example:

```
anthropic-version: 2026-10-21
```

The `anthropic-beta` header takes an array of AnthropicBeta values. Although both can be omitted, an OAuth access token with the `org:admin` scope is still required, and Admin API keys are not accepted.